**Catching intake posts where nobody tagged Claude**

People in a Slack intake channel do not always tag `@Claude` when they post a request. A standing role, meaning directions saved to channel memory for handling requests, can be written to respond whenever someone tags Claude, which leaves the untagged posts outside that wording. A weekly rollup covers the gap by sweeping those posts as well. Marketing teams using Claude Tag find that rollup in the recipe called Triage requests.